Yuki, a backend developer on a Pro plan, would like to steer a coding session by talking while she sketches on a whiteboard. Claude Code supports this through voice calls. During a voice call she talks to Claude, Claude answers out loud, and it passes her requests to the Claude Code session. She cannot walk away from the screen entirely, though: permission prompts and plan approvals still appear on screen, and she has to answer them there. Voice calls are in beta. They are available on Pro, Max, Ultra, and Team plans, on the web, in Claude Desktop, and on Claude Mobile for iOS and Android. Yuki's Pro plan qualifies, so she can open a session and click "Talk to Claude" in the prompt box.